A developer who prefers YAML to command-line flags can write the body of a Claude Messages API request (`model`, `max_tokens` and `messages`) in YAML and supply it on standard input. A heredoc is one way to do that. The command that reads it is `ant messages create` in the `ant` CLI, which also takes the same values through `--model`, `--max-tokens` and a repeatable `--message` flag.

```bash
ant messages create <<'YAML'
model: claude-opus-5-6
max_tokens: 1024
messages:
  - role: user
    content: Hello, Claude
YAML
```